**Q: Customer's terms don't match ours. What does Claude for Manufacturing's RFQ intake do?**

It flags the conflict. The `customer-inquiry-intake` skill, which turns a request for quote (RFQ) into a consistent intake form, tells Claude to flag any customer terms that conflict with the plant's standard terms and not to accept them silently.

The intake form records commercial terms as the customer stated them, covering payment, freight, packaging and liability. Where one of those stated terms clashes with the plant's standard, Claude is to call out the clash and not let the term pass through unremarked.